**Clarity AI: simulating fund classifications under proposed SFDR 2.0**

Clarity AI is a plugin listed in the Claude marketplace under the tagline "Simulate fund classifications under proposed SFDR 2.0". SFDR 2.0 is a framework proposed by the European Commission, and the plugin lets a user assess, directly from Claude, how investment funds may be classified under it.

*Input and output.* A fund can be looked up in three ways: by its name, by its ISIN or by its CUSIP, the latter two being security identifiers. What comes back is a simulated Article classification, which is the plugin's modelled answer to how the fund may be classified under the proposed framework.

*Basis of the simulation.* According to its listing, Clarity AI builds these results on two things. One is its own regulatory disclosure data. The other is its proprietary modelling of the November 2025 proposal. Because the modelling is of a proposal, each result is a simulation of a proposed framework and does not reflect final rules.

*Tools.* The plugin gives Claude four tools:

```
search_securities
sfdr20_check
sfdr20_check_by_query
interpret_sfdr20_result
```

Three of the four names contain `sfdr20`, after the SFDR 2.0 framework that the plugin models. The exception is `search_securities`.